**What is `fallback_credit_token`?**

*Saw this field in `stop_details` after Fable 5 blocked a request. What's it for?*

It lets your retry on a fallback model, such as Opus 4.8, be billed as a cache read. When Claude Fable 5's safety classifiers block a request and you are not using server-side fallback, the `stop_details` object includes a `fallback_credit_token`. Redeeming it means a cached prompt prefix carried over to the fallback request gets the reduced cache-read rate instead of being billed as a new cache write.

The Anthropic SDK's fallback middleware redeems the token on your behalf. Anthropic's Claude Cookbook fallback guide names the related beta in its Python setup:

```python
FALLBACK_CREDIT_BETA = "fallback-credit-2026-06-01"
```